A small startup selling an automated bug-finder wants the cheapest possible helpers reading code under a stronger lead model. On Claude Managed Agents, that means an orchestrator (the lead) with Claude Haiku 5.5 subagents. Anthropic's internal defect-search benchmark shows what the saving costs in quality.

With orchestrators at `high` effort and Haiku 5.5 subagents at their default `medium`, mean F1 and cost per run were 0.677 and $47 under Claude Opus 5.5, 0.687 and $88 under Claude Fable 5.1, and 0.716 and $85 under Claude Fable 5.2. Haiku 5.5 alone scored 0.577 for $25. The same orchestrators with Claude Sonnet 5.5 subagents scored 0.825 to 0.833 for $139 to $172.

An orchestrator lifted Haiku 5.5 above its solo score but left it far below the Sonnet 5.5 pairings. The startup should pick Haiku 5.5 subagents only if that lower score is acceptable.